A warehouse shift supervisor keeps noticing the same gap in the company's picking app and wants it fixed, but every time she raises it, someone else rewrites her idea and the point gets lost. Anthropic's AI-native SDLC playbook, written by Louis Claxton and dated August 21, 2026, addresses this in Stage 1: Plan of the software development lifecycle (SDLC). The play for that stage is called "Capture as intent.md." The supervisor would brainstorm with Claude and produce a markdown proto-spec, saved as `intent.md`, that records the idea once in her own words. The file states what is wanted, why, and under which constraints. Because it is human readable and version-controlled, the next stage can consume it immediately, and the idea no longer waits for someone on the product team to write it up.